An up-front plan call is a single request in which a strong model writes a plan before an executor model carries out the task, with zero interaction between the two during the run. In an eval-driven cost-reduction search for a Claude-powered app, this pattern can pay when the executor is constrained to be cheap or to be a non-Claude model. That constraint is a documented exception to the rule that teams of models are usually never worthwhile. It earns a task-shape preflight, with no guarantee of adoption.